For weeks, the maker of a ski-rental chatbot has turned eval results into a web page with a hand-written templating script that breaks whenever a metric is added.

The claude-api skill has Node report builders for this, under `shared/evals/report` in the skill's base directory (the path shown when the skill loads). `build-report.mjs` produces the full viewer. `build-report-lite.mjs` produces the lite report and is the fallback when the full builder isn't on disk. Both take the flow directory, `.claude/hillclimb/<flow>/`, where the eval's results live, as their argument:

```bash
R="<base directory>/shared/evals/report"
B="$R/build-report.mjs"; [ -f "$B" ] || B="$R/build-report-lite.mjs"
node "$B" .claude/hillclimb/<flow>/
```

The second line picks the full builder if the file exists and switches to the lite one otherwise, so the same three lines work in either setup. The result to open is `.claude/hillclimb/<flow>/report.html`.